**Is there an Anthropic webinar for lawyers who want to start using Claude, and who runs it?**

Yes. Anthropic offers an on-demand webinar called "How legal teams can get started with Claude." It runs 45 minutes and is presented by Robert Mahari, whose title is Head of Claude for Legal at Anthropic. In the session, Mahari shows how Claude supports legal work, ranging from contract review to research and drafting. Anthropic's description also says the webinar covers ready-to-use artifacts that help a team get started quickly, along with how Claude works inside tools that legal teams already use, such as Word and Outlook.